**An error right after picking up yesterday's conversation**

Nadia, an analyst, resumes a Claude Code session from the day before and asks for the same sales query again. Usually it works after a brief delay. Today it fails with `No such tool available`, although the tool plainly appears earlier in the conversation.

After a session is resumed, Claude can call a tool from the saved conversation while the tool's Model Context Protocol (MCP) server is still connecting. While the server is on its first connection attempt, Claude Code holds the call for up to 10 seconds and runs it once the tool is available. That explains the usual delay. If the server doesn't connect in time, the call fails with the `No such tool available` tool error, which matches today's failure. Nadia can open `/mcp` to see the database server's status.